The verdict, explanation and token usage for a grading pass arrive together in one Claude Managed Agents (beta) event. It holds `result`, `explanation`, `iteration`, `outcome_id`, `outcome_evaluation_start_id`, `processed_at` and a `usage` object with `input_tokens`, `output_tokens`, `cache_creation_input_tokens` and `cache_read_input_tokens`. Two situations produce it: the grader (which checks work against the outcome's rubric) completes an iteration's evaluation, or an interruption hits a session with an active outcome. Its type is `span.outcome_evaluation_end`.